Quoting make-to-order jobs, writing up nonconformances and 8Ds, diagnosing breakdowns and reporting the morning numbers are plant tasks covered by skills in one plugin, Claude for Manufacturing. Anthropic hosts it on GitHub in the anthropics/claude-plugins-official repository. Anyone adopting it should know the README's warning: it is a reference implementation offered AS IS with no warranty, nobody actively maintains or monitors it, and contributions are not accepted.